**My notes say SDK middleware is a Claude API-only feature, so our Google Cloud and AWS deployments would have to go without. Still accurate?**

Those notes are wrong. Anthropic SDK middleware, which runs your code before a request is sent and after its response arrives, is stable on the Claude API and on six other platforms.

On the Google side, it is stable for Claude Models on Google Cloud in both variants, Anthropic managed and Google managed. On the Amazon side, it is stable on Amazon Bedrock, Amazon Bedrock (bedrock-runtime), and Claude Platform on AWS. Microsoft Foundry has stable support too. Your Google Cloud and AWS deployments on those platforms can use middleware for logging, custom retries, or request annotation.